**Raw definitions passed to `#add_tools` (Anthropic Ruby SDK)**

`#add_tools` on the Anthropic Ruby SDK's beta tool runner (with `betas: ["inline-tools-2026-09-15"]`) accepts raw tool definitions as well as `Anthropic::BaseTool` objects. A raw definition is sent as given, and the runner never runs it. Server tools fall in this group, and so do client tools that have nothing to run behind them; a call to such a client tool gets the "not found" error result. A raw definition also stops a tool of the same name from running.

```ruby
runner.add_tools({type: "web_search_20250305", name: "web_search"})
```